"If I experiment with this agent, will tonight's job pick up my half-finished edits?" The question comes from a new hire at a crossword-publishing app, where an agent reviews clue submissions every night.

It will not. The nightly job is a scheduled deployment, the Claude Managed Agents beta feature that starts sessions on a cron schedule, and a deployment runs one version of its agent. It holds on to that version however often the agent changes afterward. The reverse also applies: finished improvements don't reach the job on their own. When the edits are ready, she updates the deployment and supplies the same agent ID again in `agent`, which moves it to the agent's latest version. In Python:

```python
client.beta.deployments.update(
    deployment.id,
    agent="agent_01ghi789",
)
```

Each run record's `agent.version` shows which version was used.